`buyer-read` is one of seven sales skills in the Humantic AI plugin for Claude. It works out how one specific person communicates, what drives them and how to approach them, and it is used before a seller reaches out, calls or pitches. The skill is meant for moments when a seller says "who is this person" or "how should I approach them".